**Q: I believe the Smartsheet connector gives Claude just a couple of dashboard tools. Am I remembering that correctly?**

You are. The Smartsheet connector for Claude accesses Smartsheet dashboards with two tools:

```
list_dashboards
get_dashboard
```

The first lists dashboards and the second gets a dashboard. Both names refer to retrieval. The tool list on the connector's Claude marketplace page on claude.com shows nothing named for creating, updating or deleting a dashboard, which differs from rows, columns and comments, where it lists add, update and delete tools such as `add_rows`, `update_column` and `delete_comment`.